**Watching an agent change versus assembling one**

Flipping a switch and observing the effect is one way to learn in Anthropic's Agent SDK workshop, and putting together an agent yourself is the other. The switch-and-watch tour is the guided demo, found in `01-guided-demo`. Assembling your own agent from a supplied box of ready-made tools and sub-agents happens in the breakouts, found in `02-breakouts`. Both directories belong to the `anthropics/agent-sdk-workshop` repository.